**I'm setting up a help center from scratch. How does the customer-support plugin's /kb-article skill want articles grouped?**

The /kb-article skill, part of the customer-support plugin in Anthropic's knowledge-work-plugins GitHub repository, tells Claude to organize knowledge base articles into a category hierarchy that matches how customers think. Its suggested hierarchy has five top-level categories:

1. Getting Started
2. Features & How-tos
3. Integrations
4. Troubleshooting
5. Billing & Account

Each of the five has subcategories beneath it. Some have fixed names, such as Account setup under Getting Started or Known issues under Troubleshooting. Others are placeholders to fill in with your own product's feature areas and integrations.